**Q: A reviewer called my expired reminders dead weight and wants them pruned from `messages`. What do we actually gain by leaving them?**

Two things, and both come from earlier messages staying unchanged. First, the prompt cache keeps matching. Second, on models with preserved thinking, thinking blocks that come later in the conversation stay valid.

These are turn-scoped system messages in the Claude Messages API (`clear_at: "next_user_message"`, in beta with the `mid-conversation-system-clear-at-2026-08-21` header). After a later user message clears them, they render nothing and cost no input tokens, so pruning wouldn't save any. It does carry a risk: on models with preserved thinking, dropping a cleared message makes every later thinking block fail the prefix check, and the request can get a 400 error.